Tennr, a patient orchestration platform, shipped 15+ tickets to its internal offer portal in roughly a month through Claude Tag, Anthropic's beta Slack teammate, according to a September 2026 Anthropic article. They included a benefits deep-dive section built from an uploaded PDF one-pager, a "Sign your offer here" banner linking to Dropbox Sign, target bonus fields, and self-service admin controls. Claude Tag locked down a publicly exposed copy API the day it was flagged and fixed an Ashby import bug that kept resetting equity on live offers. Unasked, it posted a channel-wide notice when another bug briefly showed candidates variable comp incorrectly.